A logistics company runs its shipment-tracing agent on the Claude API for some deployments and on Google Cloud for others. The team wants a status line during long tool runs and needs a model that supports it everywhere they deploy.

Progress updates, the short notes Claude writes between tool calls, have one shared model list across the Claude API, Claude Models on Google Cloud (Anthropic managed), Claude Models on Google Cloud (Google managed) and Microsoft Foundry (hosted on Anthropic). On the Messages API of each, the feature is in beta for nine models:

- Claude Fable 5.2, Claude Fable 5.1 and Claude Fable 5
- Claude Mythos 5.2 and Claude Mythos 5.1
- Claude Opus 5.6 and Claude Opus 5.5
- Claude Sonnet 5.6 and Claude Sonnet 5.5

Requests set `thinking.display` to `"updates"` and send the `thinking-display-updates-2026-08-18` beta. Microsoft Foundry (hosted on Azure) has a shorter list.